Before writing any code, Hana, a backend engineer at an online school, wants to know which permissions her app must request to read and change Zoom account settings. She hopes one broad permission will cover everything.

The Accounts reference (`references/accounts.md`) in the Zoom plugin, a partner-built Claude plugin in anthropics/knowledge-work-plugins, advises against guessing. It notes that Zoom API scope names, the permissions an app asks for, are defined per operation and frequently use granular scope names. Its tables list methods, paths, summaries and operation IDs, not scopes. The instruction it gives is to check the Zoom API Hub operation page for the exact scopes before implementation.

So Hana picks her operations, `accountSettings` and `accountSettingsUpdate`, opens each one's API Hub page, and records the scopes shown there.